`skills.create` and `skills.versions.create` are separate methods in the Claude Python SDK, and the `.id` they return means different things. The first makes a new custom Agent Skill from uploaded files, and its `.id` is the `skill_id`. The second takes the `skill_id` of a Skill that already exists, adds a version to it, and returns an object whose `.id` is the version ID.

```python
from anthropic.lib import files_from_dir

client = anthropic.Anthropic()

skill = client.skills.create(files=files_from_dir("financial_skill"))
print(skill.id)  # skill_id

new_version = client.skills.versions.create(
    skill_id=skill.id,
    files=files_from_dir("financial_skill"),
)
print(new_version.id)  # version ID
```